**Q: My agent's repo has a `.claude/settings.json`, I have my own file in my home directory, and there's a local one too. If they disagree, which one does the TypeScript Agent SDK use?**

For most settings, the local file wins. When the Claude Agent SDK for TypeScript (`@anthropic-ai/claude-agent-sdk`) loads more than one settings file, the order from highest to lowest is:

1. Local settings: `.claude/settings.local.json`
2. Project settings: `.claude/settings.json`
3. User settings: `~/.claude/settings.json`

A value in the project file therefore beats the same value in your home directory file, and the local file beats both. This order covers most settings, not every one. It also applies only among files that actually load, which the `settingSources` option controls. Omitting that option loads all three.